`created_at`, `updated_at` and `badge_issued_at` are the RFC 3339 timestamp fields of an enrollment returned by List Academy Enrollments, a beta Claude API endpoint:

```json
"badge_issued_at": "2026-12-08T18:04:10Z",
"created_at": "2026-12-03T16:20:00Z",
"updated_at": "2026-12-08T18:04:10Z"
```

`created_at` is when the member first enrolled in the Claude Academy course. `badge_issued_at` is when the member's badge for the course was issued, and it is null while the member has no badge. The endpoint takes an Admin API key with `read:academy` and serves Claude Enterprise organizations only, excluding Claude Platform (Claude Console) organizations and organizations with HIPAA readiness enabled.